# Choosing how a Claude Code run starts: `/loop` or `/schedule`

A Claude Code run needs something to begin it: a person, a timer, or an event such as a failed CI check or a new pull request. The right mechanism depends on whether a session stays open.

**A session is open and you want a prompt repeated.** Use `/loop`, which re-sends a prompt on an interval inside the current session:

```text
/loop 15m check CI on this branch, and if it's red pull the failing job's log, fix it and push
```

Every repetition becomes one more turn in that same session. For that reason, avoid leaving a loop running in a conversation that is already long.

**The work has to happen while your laptop is closed.** Run `/schedule` in the Claude Code CLI. It creates a cloud scheduled task, which runs on a timer. This command requires a claude.ai login; an API key will not do.

**The work should react to an event instead of the clock.** A cloud scheduled task accepts two additional triggers. For GitHub events, ask Claude to add the trigger. For an API trigger, go to claude.ai/code/routines.

| Need | Mechanism |
| :- | :- |
| Repeat a prompt in an open session | `/loop` |
| Run on a timer with the laptop closed | `/schedule` |
| Start on a GitHub event | Ask Claude to add a trigger to the cloud scheduled task |
| Start from an API call | Add a trigger at claude.ai/code/routines |

Two precautions come before leaving a cloud scheduled task running. Put a GitHub branch rule on `main` that the task can't bypass, and observe the first few runs of anything new before trusting it unattended.